After importing a zip file into Claude Desktop on third-party (3P), a user may find sessions but no memory or project files, perhaps with a message like **Memory and project files weren’t imported**. Running the import a second time with the same file is the fix, and **Nothing new to import** on the **Review** step is no reason to skip **Import**. An unavailable **Continue** button on the preceding step, or a missing prompt afterward, means updating both devices to 4.23118.0 or later and exporting again. The option to click at that prompt is **Import as my own**.